**Choosing a model, instructions and tools: which call takes them?**

Three decisions shape an assistant built on Claude Managed Agents: which model it uses, what its system prompt says and which tools it has. A Ruby developer records all three on the agent, not on each session. They are the `model:`, `system_:` and `tools:` arguments of `client.beta.agents.create`, and a session picks them up by referring to that agent, for instance with `agent: agent.id`. The exception is a session-only override, made with the `agent_with_overrides` form of the session's `agent` parameter.